Suppose a vault on Claude's API platform, a container for agent credentials, gets a new display name. The Compliance API activity feed at `GET /v1/compliance/activities` can show "display_name" among the settings in the update, yet neither the old nor the new name is stored there. The same holds for "metadata". Setting names go in the optional `updated_fields` array, the vault is given by `vault_id`, and the activity type for such changes is `platform_vault_updated`.